**First time doing this, so sorry if it's obvious. I made the new workspace and turned on EFS in the Console. Does my app code need to change, or does it pick that up by itself?**

Your requests need to carry the new workspace's ID. Enterprise Frontier Safeguards (EFS), which is in beta, is turned on per workspace on Claude Models on Google Cloud (Anthropic managed), and it applies to every request to every model in that workspace. Any request that EFS should cover has to use the ID of the workspace you created for it.

Start with the test requests that you send to check the setup: they must use that ID. The requirement doesn't end after testing, so every later request that you want under EFS uses the same ID.